Sent to a stalled self-hosted session, `user.interrupt` re-queues failed work in Claude Managed Agents (beta). The situation arises when a worker in a self-hosted environment claims a work item and then fails it, for instance on a memory-store mount error, leaving the session `idle`. After the interrupt, the next worker claim attempts the item again. With the Python SDK:

```python
client.beta.sessions.events.send(
    session.id,
    events=[{"type": "user.interrupt"}],
)
```